**A friend told me that once Gmail is connected, Claude keeps scanning the inbox in the background. True?**

In general, no. With the Gmail connector, Claude searches your email only when your request calls for it, for example when you ask it to find emails about the Q4 budget review.

There is one exception your friend may have had in mind: Claude Duet, which checks your connected apps every few hours. Outside of Claude Duet, searches are tied to what you ask. Once Gmail is connected, Claude does run those searches and read email without asking for approval by default.